The Security Guidance plugin's listing in the Claude marketplace says that it detects eight major vulnerability categories. The ones named include command injection in GitHub Actions workflows, unsafe `child_process.exec()` calls, usage of `eval()` and `new Function()`, XSS (cross-site scripting) vectors like `dangerouslySetInnerHTML` and `innerHTML`, Python pickle deserialization risks, and `os.system()` command injection.